**A terminal command for the member list**

Seeing an organization's members from a shell takes one curl request to `https://api.anthropic.com` with a bearer token taken from `$ANTHROPIC_API_KEY`:

```bash
curl https://api.anthropic.com/v1/organizations/users \
    -H 'anthropic-version: 2026-10-21' \
    -H "Authorization: Bearer $ANTHROPIC_API_KEY"
```

The version line may be dropped, since this endpoint treats `anthropic-version` as an optional header. A successful call answers with status 200 and a JSON page of users. The operation behind the command is List Users, part of the Claude API's beta organization endpoints.